`phone_sms:write` is the Zoom classic OAuth scope described as "View and manage your Zoom Phone SMS information", and `phone_sms:write:admin` is its counterpart described as "View and manage all users' Zoom Phone SMS information". In `classic-scopes.md`, the scope reference bundled with the Zoom plugin in Anthropic's knowledge-work-plugins repository, each of the two has exactly one associated API, Post SMS message.